# Worked Example: Reading Workspace Rate Limits on Google Cloud (Anthropic Managed)

An administrator who uses Claude through Google Cloud (Anthropic managed) wants to see which rate limits have been overridden for one workspace. The Claude API's List Workspace Rate Limits endpoint answers that, and the request comes together in three parts.

**The URL.** She starts from the Google side: the host `claude.googleapis.com`, then `/v1/projects/` with her Google Cloud project, then `/locations/global`. The next segments are `/claudeOrganization/invoke`. After those she appends the ordinary Claude API path, `/v1/organizations/workspaces/$WORKSPACE_ID/rate_limits`. Two values vary in the finished address: the project, held in `$ANTHROPIC_GOOGLE_CLOUD_PROJECT`, and the workspace, held in `$WORKSPACE_ID`.

**The credential.** The bearer token on this platform is a Google Cloud access token, so her Anthropic API key plays no part. The command `gcloud auth application-default print-access-token` prints the token, and shell substitution with `$(...)` places it in the `Authorization` header. That header is written in double quotes so the shell performs the substitution.

**The version.** She adds `anthropic-version: 2026-10-21`, the value that the Claude Platform on AWS form of this request also carries.

```bash
curl https://claude.googleapis.com/v1/projects/$ANTHROPIC_GOOGLE_CLOUD_PROJECT/locations/global/claudeOrganization/invoke/v1/organizations/workspaces/$WORKSPACE_ID/rate_limits \
    -H 'anthropic-version: 2026-10-21' \
    -H "Authorization: Bearer $(gcloud auth application-default print-access-token)"
```

The endpoint returns a `data` array with one entry per rate-limit group that has at least one workspace-level override. She left out the `limit` query parameter, so every matching entry comes in a single page and `next_page` is `null`. To see values inherited from the organization as well, she would set the query parameter `include_inherited=true`.